An operations manager at a small investment firm asks what kind of file her analysts will receive before a company reports, and whether it can be read on a laptop and also handed out on paper. The report produced by the earnings-preview-beta skill, part of the S&P Global plugin in anthropics/financial-services, is a single self-contained HTML file. Its CSS is embedded, so there are no external stylesheets to send along with it. Interactive charts come from the Chart.js library, which is loaded from a CDN (content delivery network). A responsive layout works on screens and in print, and the print styles sit in an `@media print` block that includes rules such as:

```css
.chart-container { break-inside: avoid; }
table { break-inside: avoid; }
```

The target length is 4-5 printed pages.